An event-planning firm is moving its install to the correct Claude Enterprise MCP tunnel after using another tunnel's ID. While the developer deploys the fix, an Owner opens the correct tunnel's page and sees this install's certificate authority (CA) fingerprint marked revoked under **Certificates**.

With a server certificate issued by the tunnel's setup component, the response is to replace the CA that setup created right away. The developer records the old fingerprint, because two cleanup steps use it. He compares it with the fingerprints of the wrong tunnel's installs, including stopped ones, and keeps that CA there if another install prints the same one. Otherwise an Owner revokes it on the wrong tunnel, along with tokens this install used there that no other install needs.

Research preview tunnels (**Beta** badge, **Beta token**, or no **Connect tokens** section in claude.ai) require release 3.0.0 or later.